The create-endpoint rate limit of Claude Managed Agents (beta) is 300 requests per minute for each organization. It covers the calls that bring a resource into existence, with agents, sessions and environments as examples. Retrieve, list and stream calls are read operations and have their own limit of 1,200 requests per minute. Beyond the create limit, organization-level spend limits and usage-tier rate limits also govern usage.